**Forum thread: "Why does `usage.input_tokens` say 412 when my first model read 535?"**

*Question.* I call `claude-fable-5` on the Claude API with server-side fallback (beta header `server-side-fallback-2026-07-01`), so a refused request gets retried on another model. This came back, with `FALLBACK_MODEL_ID` standing for the model that answered:

```json
{
  "usage": {
    "input_tokens": 412,
    "output_tokens": 264,
    "iterations": [
      {
        "type": "message",
        "model": "claude-fable-5",
        "input_tokens": 535,
        "output_tokens": 0,
        "cache_read_input_tokens": 0,
        "cache_creation_input_tokens": 0
      },
      {
        "type": "fallback_message",
        "model": "FALLBACK_MODEL_ID",
        "input_tokens": 412,
        "output_tokens": 264,
        "cache_read_input_tokens": 0,
        "cache_creation_input_tokens": 0
      }
    ]
  }
}
```

Shouldn't the top number be 947? And did I pay for the 535?

*Accepted answer.* The top-level counts cover one attempt only, the one that produced the message you received. They never sum tokens across models, which is why 412 and 264 match the second entry exactly and 947 appears nowhere.

For the complete picture, go through `usage.iterations`, where each attempt is recorded. Your first entry, typed `"message"`, is `claude-fable-5` declining with 535 input tokens and no output. The second, typed `"fallback_message"`, is the model that answered. Both entries carry their own `cache_read_input_tokens` and `cache_creation_input_tokens`, which are all zero here.

Your JSON can't tell you whether the 535 tokens cost anything. A declined attempt lists its tokens even when it isn't billed. Since this one stopped before any output, it is billed only if its category is among the billed categories, and that category is in `trigger.category` on the `fallback` block following the attempt.